Twenty thousand paper excerpts sit in Amara's Hugging Face dataset, and her script loads them into search one row at a time. She is a machine learning engineer building a Claude research agent.

The Claude Cookbook tutorial "Claude RAG agents with LangChain v1" (March 14, 2024; Python 3.10.12, `pinecone-client==3.1.0`) works in batches of 100. It converts the dataset to a pandas dataframe, embeds each batch with Voyage AI's `voyage-2` through the LangChain `VoyageEmbeddings` object `embed`, and adds it to the Pinecone `index` with `upsert`:

```python
data = dataset.to_pandas()
batch_size = 100

for i in range(0, len(data), batch_size):
    i_end = min(len(data), i + batch_size)
    batch = data.iloc[i:i_end]
    ids = [f"{x['doi']}-{x['chunk-id']}" for _, x in batch.iterrows()]
    texts = [x["chunk"] for _, x in batch.iterrows()]
    embeds = embed.embed_documents(texts)
    metadata = [
        {"text": x["chunk"], "source": x["source"], "title": x["title"]}
        for _, x in batch.iterrows()
    ]
    index.upsert(vectors=zip(ids, embeds, metadata, strict=False))
```

For 20,000 rows of `jamescalam/ai-arxiv2-chunks`, that makes 200 batches.